**Why does Claude Desktop show a device code instead of our SSO login?**

*I added `bootstrapOidc.clientId` and `bootstrapOidc.issuer` as two entries in our MDM profile. No errors anywhere, yet users get a device-code flow.*

The separate entries are the cause. In an MDM profile, `bootstrapOidc` (the key describing the OpenID Connect provider used to sign in to your bootstrap server) must be written as one JSON string. Separate values such as `bootstrapOidc.clientId` do not work, and Claude Desktop silently uses the device-code sign-in instead, which explains the missing error. Remove the dotted entries and create a single `bootstrapOidc` key whose string value is the whole object:

```json
{"clientId":"YOUR_CLIENT_ID","issuer":"https://idp.example.com","scopes":"YOUR_SCOPES"}
```